**Trigger condition only**

"Trigger condition only — output format goes elsewhere" is a heading in the worked example of the plugin-dev plugin's agent triggering guide, part of its agent-development skill. It means that a scenario in a Claude Code agent's "When to invoke" list states when the agent applies and leaves the shape of its results to another part of the file. The example defers to an Output Format section:

```markdown
- **Review.** The user asks for a review. Run the review and report findings as specified in the Output Format section.
```